**Dictation and model training (commercial products)**

Dictation, the feature of the Claude mobile apps that converts a spoken prompt into text, does not supply voice data for model training. Anthropic does not use the user's voice to train its models. This statement applies to Anthropic's commercial products, such as Claude for Work and the Anthropic API, and it concerns the user's voice specifically.